**Input that exceeds the visible messages**

A developer adds up the user text, tool calls and tool results in a cached Claude API conversation with thinking enabled, and the usage metrics show more input than that sum. One contributor is earlier reasoning that was sent back and served from the prompt cache, since it is counted as input tokens too. Any token budget or cost model has to leave room for it. The content responsible is the set of thinking blocks read from cache.